A newly hired security lead at a software company inherits a long queue of old, unresolved bug tickets, along with a fresh batch of AI scan results he could forward to developers today.

Teams cited in Anthropic's guide "Using LLMs to secure source code" faced both problems. Multiple teams shared the same lesson about forwarding: if product engineers receive a pile of findings where a majority are non-exploitable, they lose trust in the reports and give up. Those teams also prioritize critical and high severity findings to avoid overwhelming the engineers downstream.

On the old queue, other teams found a win by pointing the model at their existing backlog, which held open findings from prior scanners, prior models and bug-bounty intake. They cleared hundreds of stale items in days.